# Questions and answers for evaluating the commerce-agents repository

**What are the license and support status?**
The `anthropics/commerce-agents` repository is copyright 2026 Anthropic PBC and released under the Apache License 2.0. Anthropic describes it as a reference implementation. It is not maintained, and it does not accept contributions.

**Does it come with MCP connectors?**
It ships none. The shopping agent and the merchant agent both reach a business's systems by way of the backend interfaces.

**Which connectors would a deployment target?**
An official connector is the integration target wherever it is the source of record. For finance the README lists Stripe, Square, PayPal and QuickBooks. For analytics warehouses it lists Snowflake, BigQuery, Databricks and Amplitude, and for delivery Slack, Google Drive and Gmail.

**How can the code be checked locally?**

```bash
ruff check . && ruff format --check . && pytest && python scripts/check.py
python scripts/verify_all.py
python scripts/smoke_chat.py --vertical travel
```

The second command runs the first line's checks plus deploy dry runs and web builds. The third holds one live conversation and needs an API key.

**What does continuous integration cover?**
CI installs from `requirements-dev.txt`, the file that adds pytest and ruff, on two versions of Python. It builds all eight web apps as well.

**Are the packages installed from the public package index?**
They are not. The pin files install each package from its directory, never from the index, and CI checks that the package names remain unregistered there.